**Q: Our monorepo is huge, and Claude Code says it's too large to bundle for ultrareview. Is there another route?**

Use PR mode, which is what Claude Code prompts you to do in this case. For a branch review, ultrareview (Claude Code's research preview cloud code review) bundles the repository state and uploads it to a cloud sandbox. In PR mode, the sandbox clones the pull request from `github.com` instead, and nothing is uploaded from your machine.

For a repository on `github.com`, push your branch, open a draft PR, and run:

```text
/code-review ultra <PR-number>
```

The GitHub account connected to your Claude account needs read access to the repository. Claude Code still refuses a pull request whose diff is too large.